**Passing context from hooks and session IDs to skills in Claude Code**

Two extension needs were addressed in Claude Code 2.1.9. A skill that needs to know the current session ID can obtain it through string substitution, by using `${CLAUDE_SESSION_ID}`. A hook that needs to hand extra context to the model can do so if it is a `PreToolUse` hook, by returning `additionalContext`.